**The report is missing from the first place you looked**

A managed-services technician is connected remotely to a sales manager's Windows laptop. Outlook stopped responding that morning while Claude for M365 was working, yet the machine-wide folder, `C:\ProgramData\Microsoft\Windows\WER\ReportArchive`, shows nothing for that time.

There is a second location. Windows Error Reporting, which keeps a report for each crash or hang, also has a per-user folder. Those reports are usually saved under `%localAppData%\Microsoft\Windows\WER`, and the folder for the signed-in user is:

```text
%LOCALAPPDATA%\Microsoft\Windows\WER\ReportArchive
```

Because this path belongs to the signed-in user, the technician opens it from the sales manager's session. The per-user location comes from an archived Microsoft Learn blog post, "Windows Error Reporting (WER) for developers", which says reports are "usually" saved there, so it is the typical location rather than a guaranteed one.